**Q: We may move from the Claude API to AWS or Google Cloud. Would we lose web fetch?**

Web fetch is available, with and without dynamic filtering, on the Claude API, Claude Platform on AWS, Claude Models on Google Cloud (Anthropic managed) and Microsoft Foundry. Dynamic filtering is the feature where Claude runs code to trim fetched content before it enters the context window.

Two exceptions narrow that list. On Microsoft Foundry, deployments hosted on Azure support only `web_fetch_20250910`, with no dynamic filtering, response inclusion or cache bypass. The model matters too: for Claude Mythos Preview, web fetch is available on the Claude API and Microsoft Foundry, so check that before moving a Claude Mythos Preview workload to AWS or Google Cloud.